Reviewing a junior colleague's draft, a senior analyst notices that one figure shows revenue with no units, while two margin figures cover different spans of years. He suspects a third no longer agrees with the spreadsheet behind it, and he wants a list to check each figure against.

Task 4 (Chart Generation) of the initiating-coverage skill, in Anthropic's anthropics/financial-services repository, has a data-accuracy checklist for this. Chart data must match its origin, meaning the financial model and the valuation built in earlier tasks. Each chart needs proper units and labels, such as $ millions or percentages. Scale and range must be appropriate, time periods must be consistent across charts, and calculations must be verified.

Working down the list, he would add "$ millions" to the revenue axis, align the years on both margin charts, and compare the third chart with the model.